Two colleagues at a logistics firm read about new testing tools for Agent Skills, the instruction sets that guide Claude through a task, and each wonders how to get them. One is an operations planner who works in Cowork; the other is a developer who works in Claude Code. When Anthropic announced the skill-creator updates on March 3, 2026, it said all of them were available in Claude.ai and Cowork. The planner gets started there by asking Claude to use the skill-creator. The developer has two routes: install the skill-creator plugin for Claude Code, or download it from Anthropic's repo. The updates cover writing evals (tests of Claude's output for a given prompt), running benchmarks, and tuning skill descriptions.